**Q: Autocomplete shows nothing for `subagents`, `workflows` or `advisor` when I define an agent in Claude Managed Agents. Are those three separate settings hiding somewhere?**

They share one home. The agent object has a single field named `multiagent`, and subagents, dynamic workflows and the advisor are all configured through it. None of the three has its own top-level field, which is why your guesses come up empty.

`multiagent` is an object, and it sits at the top level of the agent definition next to `name`, `model`, `system` and `tools`. It's optional, so an agent that uses none of these features leaves it out. Only `name` and `model` are required when you create an agent with `POST /v1/agents`.